Two requests to the same Claude API URL can have different data retention eligibility, because the features in the request matter. A plain request for a Claude response qualifies under HIPAA readiness, legacy zero data retention (Legacy ZDR) and the beta Enterprise Frontier Safeguards arrangement (EFS ZDR). With `context_management` for context editing, that feature keeps ZDR eligibility but lacks HIPAA eligibility. The `code_execution` tool and the `thread` feature have neither. All of these cases run on the Messages API at `/v1/messages`.